One database password at a delivery startup is pasted into several scripts and known to half the team. It has never changed, and a new backend developer wants to know how urgent the cleanup is.

Anthropic's post "Preparing your security program for AI-accelerated offense" says static API keys, embedded credentials, and shared service-account passwords are among the first things an attacker with model-assisted code analysis will find. Its recommendation is to replace such long-lived secrets with short-lived, narrowly scoped tokens issued by an identity provider.

For a first move, Anthropic points out that every major cloud has a managed secrets store. The developer should take the single most widely shared credential, move it into that store, and rotate it, which means replacing it with a new value. Anthropic describes this step as "a useful forcing function for the rest."